**Keeping probe files out of a usage count**

A board-game café chain counts objects under `transcripts/` to estimate how much its Claude-based rules explainer gets used. Its developer wants to be sure that test files from Anthropic's setup check never inflate the count or disturb real transcripts.

Enterprise Frontier Safeguards (EFS) on Claude Platform gives that check its own source identity, the label naming a session's job: `anthropic-efs-transcripts-check`, within the transcripts role of the customer-held Amazon S3 bucket. All of its S3 grants stop at `transcripts/test-setup/*`. There it may call `s3:PutObject`, provided the write uses SSE-KMS, names the stack's key ARN and carries `If-None-Match`. It may also call `s3:ListBucketVersions`, `s3:DeleteObject` and `s3:DeleteObjectVersion` on its probe.

Excluding `transcripts/test-setup/` from the count is enough, since the check can neither write nor delete elsewhere under `transcripts/`.